**Should my cache key custom roles per organization?**

*Multi-org Claude Enterprise setup under one parent. Groups look identical across orgs, so I planned a single global table of custom roles, filled using one org's Admin API key.*

Groups and custom roles are scoped differently, so that plan leaves gaps. Groups belong to the parent organization and every organization under it. The catalog of custom roles, on the other hand, is separate for each organization.

In practice, a shared group's `role_ids` field can hold the ID of a role from a sibling organization. Requesting it with `GET /v1/organizations/rbac_roles/{rbac_role_id}` returns 404 for your key when the role belongs to a different organization under the same parent. Store roles by organization, and have your code expect that 404.